Sending `tool_choice` of type `any` or `tool`, the two values that force a tool call, to a Claude model that rejects forced tool use produces an HTTP 400 from the Claude API. The rejection also applies on `count_tokens` and on Batches. The affected models are Claude Fable 5.1 and 5.2, Claude Mythos 5.1 and 5.2, Claude Opus 5.5 and 5.6, and Claude Sonnet 5.5 and 5.6. The error text is:

```
tool_choice: type "tool" and "any" are not supported for this model.
```